**Troubleshooting: a custom tool call gets no result in a self-hosted sandbox**

*Applies to:* Claude Managed Agents (beta) with a self-hosted sandbox, where your own worker runs the session's tool calls.

*Symptom:* The agent called a custom tool and the call has not come back. The session's status is `idle`, and its stop reason is `requires_action`.

*Check 1: Is the call waiting for you?* The call may need your tool confirmation. In that case the session is waiting on your decision.

*Check 2: Does anything serve the tool?* A custom tool needs a worker or a client to handle its calls. If neither one serves that tool, the call gets no result. Have a worker or a client serve it.

*A look-alike to rule out:* The same `idle` state with `requires_action` also shows up, with no error event, shortly after a worker claims a session and fails to mount one of its memory stores. The worker's log records that failure. After fixing the cause on the host, send a `user.interrupt` event so that the work is queued again and the mount is retried.

*A different problem:* A tool that wraps an MCP server can hang inside the MCP call. If the MCP client carries no timeout, expect an error tool result only when a backstop, a fallback time limit, fires. On a worker built with the Go SDK, that backstop is the worker's tool call limit, and it fires after 325 seconds. A worker built with the Python SDK uses the same limit and waits the same 325 seconds.